**Why one bad seed event leaves you with no session**

A Claude Managed Agents session is never created with only part of its seed events: either every event passes validation or the session does not come into existence. If you send three `user.message` events and the third fails, the first two do not start anything. The ceiling is 50 events, handled in sequence, each a `user.message` or a `user.define_outcome`. These rules govern `initial_events` on `client.beta.sessions.create`, which Python code can use with `anthropic>=0.118.0` and the beta header `managed-agents-2026-04-01`.